Deciding where a new Claude Code plugin will live is left to the user in the plugin-dev toolkit's guided creation workflow. Before any directories are made, Claude is directed to put the question "Where should I create the plugin?" to the user. The suggested answers are a custom path, the directory currently in use, or `../new-plugin-name`. Just ahead of that question, Claude is to pick a name that describes the plugin and uses kebab-case. These two actions open Phase 4 (Plugin Structure Creation) of `/plugin-dev:create-plugin`.